**Q: I'm new to Zoom Contact Center events, and `contact_center.user_status_changed` doesn't seem to show up in my app. Where do I start?**

Missing events are a common Developer Forum ask, according to the Contact Center reference in the partner-built Zoom plugin for Claude (Anthropic's knowledge-work-plugins repository). It covers `contact_center.user_status_changed` or engagement events that appear missing, and documented events that do not fire as expected in a given lifecycle. Its checks include these:

- Attach your listeners before the channel or session starts.
- Verify event coverage for the specific channel and engagement phase you are working with.
- Confirm that network or security layers are not blocking webhook deliveries.